**Q: I came across something called AI Lawyer in the Claude marketplace. What is it supposed to be for?**

AI Lawyer is a plugin listed on the Claude marketplace at claude.com/marketplace/plugins/ai-lawyer. Its listing names four kinds of work: legal research, contract analysis, agreement drafting and workspace management. Those areas line up with the skills packaged in the plugin. The legal-research skill answers legal questions with sources and limits, contract-review examines contracts kept in AI Lawyer, document-drafting produces agreements, and case-organization arranges chats and documents into cases. A fifth skill, get-started, covers setting up and trying AI Lawyer once it is connected. The listing page has an "Add to Claude" link.